`pwsh` is the shell name that the `ant` CLI, the terminal tool for the Claude API, takes when generating PowerShell completion. In PowerShell, the `@completion` argument is written inside quotes. Piping the result through `Out-String` and `Invoke-Expression` enables completion:

```powershell
ant '@completion' pwsh | Out-String | Invoke-Expression
```

For completion that persists across sessions, append the script to `$PROFILE`:

```powershell
ant '@completion' pwsh >> $PROFILE
```